An `execute` override widens what Claude is offered by a beta browser toolset driver in Anthropic's Python and TypeScript SDKs. Ordinarily a member (browser operation) you don't implement is sent to the API as disabled. With the override, the SDK counts all members as implemented, and each one that's on by default is offered, even those the driver has no code for. Disable those in `configs` before putting the driver to use.